**Question:** Is there any record of Anthropic staff viewing data in an EFS workspace? And could I toggle that logging off later?

**Answer:** There is a record, and you can't disable it. The feature is Access Transparency, which logs when Anthropic personnel access covered data. On Claude Platform, turning on Enterprise Frontier Safeguards (EFS) for a workspace also turns on Access Transparency for that workspace, and the change is permanent.

Allow for a delay at the start. Access Transparency might record nothing for up to 2 hours after it turns on, so an empty record during that window doesn't tell you whether access occurred.